**Q: In one of our cross-workspace channels on Slack Enterprise Grid, Claude answered with something about none of the workspaces being set up. What's it telling me?**

The full message is "None of the Slack workspaces this channel is shared with is set up for Claude Tag yet. A workspace admin can set one up here." Claude Tag sends it in a channel shared across workspaces in an Enterprise Grid when not one of the sharing workspaces has been paired with a Claude organization on a Team or Enterprise plan. It is the shared-channel form of "This workspace isn't set up for Claude Tag yet." A workspace admin needs to run the pairing flow for one of those workspaces.